**Calling an OAuth-protected MCP server from Claude Managed Agents always means I store a secret somewhere, doesn't it?**

Not always. Workload authorization grants let an agent call an OAuth-protected MCP server with no secret for you to store. They are signed and short-lived, and the agent makes the call as itself.

The feature is grouped under vaults in Claude Managed Agents. Vaults hold per-user credentials for third-party services, which you register once and reference by ID at session creation. A workload authorization grant serves a different need: it suits the case where the agent should reach the OAuth-protected MCP server under its own identity.